An eval hill-climb on a Claude-powered app often ends with options unexplored. Perhaps the grading model could switch to `claude-sonnet-5-6`, a tool such as `summarize` has a description that remains vague, or `effort=medium` showed a latency benefit without a prompt tuned to match. Some ideas may have exceeded the scope permitted for changes. All of these should be volunteered in specific terms, unprompted, under the "What you'd try next" item of the final `/claude-api hillclimb` report.